A lecturer in urban planning has three weeks to prepare a new course. She knows the subject well, but has no syllabus or assignments yet, and she can only guess which topics will confuse the class.

Anthropic says Claude helps university faculty build richer course materials faster, with the faculty member's own expertise as the starting point instead of a blank page. The lecturer's knowledge of planning is therefore what the work begins from.

Anthropic names three tasks for faculty, and they match her three gaps. She can draft syllabi with Claude. She can design assignments that require original thinking. She can also work through where students are likely to get stuck before she is in the room with them.